A data platform manager has to draft acceptance criteria for a tool that turns employees' questions into SQL, and "the answers look right" is all she has so far. The Promptfoo evaluation in the Claude Cookbook guide "Text to SQL with Claude" (September 23, 2024) gives her a checklist. Promptfoo is an open source LLM evaluation toolkit, and the guide's tests cover five dimensions:

1. Model type: both a Haiku model and a Sonnet model are evaluated.
2. Syntax: the SQL is valid and executes without errors.
3. Query semantics: the SQL captures the question's intent, with correct tables, proper joins, and appropriate aggregations and groupings.
4. Result correctness: the SQL is executed against a test database and its results are compared with expected outcomes.
5. Complex queries: the system handles multi-table joins, subqueries, window functions and complex aggregations.

She runs the tests with `promptfoo eval`.